Before anyone joins a diabetes trial, the site runs blood tests to see who qualifies, and many people are turned away at that stage. The research nurse reviewing the draft protocol finds that it uses the word "participant" for everyone, whether tested or actually entered into the trial.

The NIH/FDA protocol template included with the clinical-trial-protocol skill in Anthropic's anthropics/healthcare repository addresses this among its eligibility guidelines. If participants require screening, the protocol should distinguish screening participants from enrolling participants. It should also determine whether screening procedures will be performed under a separate screening consent form. The template leaves that choice to the study team and asks that it be determined. The nurse suggests wording that treats screened and enrolled people as distinct groups and raises the consent form question with the investigator.